Graduate students who use a literature-search assistant complain about its running commentary. While it works through dozens of papers, the notes it posts run to full paragraphs, and the students only want to know what was checked and what comes next. The developer is considering trimming the notes in code.

The assistant runs on Claude Opus 4.8, which writes user-facing progress updates during long agentic runs. When the length or contents of those updates don't suit a use case, the remedy is in the prompt: say explicitly what an update should look like, and supply examples.

```text
While you search, keep each progress update to one sentence: what you just
checked, then what you will check next.

Example: "Checked 12 papers on soil carbon; moving on to irrigation studies."
```

The instruction covers both length and contents, and the sample gives Claude Opus 4.8 a concrete pattern to follow.